**Q: Some of our teams use Claude Code on Google Cloud's Agent Platform and others on Amazon Bedrock. Can we get everyone's numbers into the monitoring system we already run?**

OpenTelemetry export suits that setup. Claude Code can export metrics from each developer's machine to your own observability stack, and this works whichever provider serves the requests. What arrives is broken out per user: token counts, costs, and tool activity.

It fills a real gap on cloud providers. Claude Code usage on Amazon Bedrock, Google Cloud's Agent Platform, and Microsoft Foundry isn't reported back to Anthropic, so Anthropic's analytics dashboards and the Claude Code Analytics API can't show it to you.